"What exactly am I agreeing to?" asks the owner of a fantasy-football lineup advisor built on Claude, just before an automated tuning loop starts editing her repository. She has an eval and a score she wants to raise, but nothing written down about how the work will proceed.

The eval hill-climbing workflow (`/claude-api hillclimb`) answers that before any file is touched. Hill-climbing means running the eval, reading the failures, changing the codebase and running again. The plan that gets a clear yes first has three pieces:

1. A scope table showing what will change and what won't be touched.
2. A decision on who applies each round's changes.
3. A short approach paragraph describing how the loop will run.

The plan is produced by default, without her having to ask, so she can let the loop run without checking in every twenty minutes.